**Q: Some of my Claude Haiku 5.5 prompts are short questions and some are 150,000-token document dumps. Same rate for both?**

No, Claude Haiku 5.5 has two price tiers set by prompt length, with the boundary at 100,000 tokens. Prices are USD per MTok (million tokens):

| Rate | Prompts up to 100,000 tokens | Prompts over 100,000 tokens |
| :-- | :-- | :-- |
| Base input | $0.10 | $0.50 |
| 5-minute cache writes | $0.125 | $0.625 |
| 1-hour cache writes | $0.20 | $1 |
| Cache hits and refreshes | $0.01 | $0.05 |
| Output | $0.50 | $2.50 |

Your short questions fall in the first column and the 150,000-token prompts in the second. Every rate in the long-prompt tier is five times higher, including output and the prompt cache rates.